**Scope of the `anthropic-read` policy in the EFS S3 setup?**

`anthropic-read` is the policy of the `read` role that the Terraform file creates for an Enterprise Frontier Safeguards (EFS) customer-held S3 bucket on Claude Platform. It covers three prefixes, `slab/`, `media/` and `slab-manifest/`, along with their counterparts under `safeguards-data/`.

On those prefixes it allows `s3:GetObject` and `s3:GetObjectVersion`. It also allows `s3:ListBucket` and `s3:ListBucketVersions`, restricted to the same prefixes by an `s3:prefix` condition. Its only KMS action is `kms:Decrypt` on the bucket's key, usable only through S3 because of a `kms:ViaService` condition.

The policy grants no write and no delete, and prefixes such as `transcripts/` and the review folders are not in it.